# Briefing: required inputs that are easy to miss in the Google Drive API v3

These points come from the google-drive-api skill in Anthropic's claude-tag-plugins repository.

**Comment calls need `fields=`.** This param selects the response fields, and comment endpoints supply no default. For `GET /files/{fileId}/comments` it must name comment subfields, as in `comments(id,content,author,resolved,replies)`. The optional list params are `pageSize`, `pageToken`, `includeDeleted` and `startModifiedTime`.

**Creating a shared drive needs `requestId`.** A body of `{"name": "..."}` is not enough for `POST /drives`; the client generates a `requestId` query param for idempotency. The other shared-drive calls are `GET /drives` for the drives the user is a member of, `GET`, `PATCH` and `DELETE` on `/drives/{driveId}`, and `POST /drives/{driveId}/hide` or `/unhide`.

**A resumable upload needs the file size at the start.** The opening `POST ?uploadType=resumable` carries metadata JSON plus `X-Upload-Content-Type` and `X-Upload-Content-Length`. The skill's example measures the file with `wc -c`, since `stat -c %s` is GNU-only while `wc -c` is portable across GNU and BSD/macOS:

```bash
SIZE=$(wc -c < demo.mp4 | tr -d ' ')
```

**The content `PUT` needs a session URI.** That URI arrives in the `Location` response header. When the header is missing, the session was not created, and the example prints the response (held in `RESP`) and stops:

```bash
if [ -z "$SESSION_URI" ]; then printf '%s\n' "$RESP" >&2; else
  curl -sS -X PUT "${SESSION_URI}" -H "Content-Type: video/mp4" --data-binary "@demo.mp4"
fi
```

**Chunks need the right size.** Content sent in pieces uses multiples of 256 KiB with `Content-Range`. After an interruption, a `PUT` with `Content-Range: bytes */<total>` reports progress so the upload can resume.